**Three Fable models, two each of Mythos, Opus and Sonnet**

`claude-fable-5`, `claude-fable-5-1` and `claude-fable-5-2` are joined by `claude-mythos-5-1`, `claude-mythos-5-2`, `claude-opus-5-5`, `claude-opus-5-6`, `claude-sonnet-5-5` and `claude-sonnet-5-6` as the models listed for prompting a silent, tool-calling agent to report its progress. Zero data retention (ZDR) eligibility comes with the feature, although Covered Models are subject to restrictions. The feature is the quiet-agent reminder pattern on Claude Platform, which is in beta and uses the header `thinking-display-updates-2026-08-18`.